Support teams that can think more strategically about customer experience, and about "what makes interactions genuinely valuable," are the result one executive credits to Claude. In that executive's account, the company is going beyond automating customer service and raising it to "truly human quality." The claim belongs to Fergal Reid, VP of AI, whose testimonial appears on Anthropic's customer support solutions page.